On a newsroom's development server, `~/projects/archive` is a shortcut pointing to `/srv/archive`. Lena, the administrator, permitted `~/projects` and the shortcut as well, yet the Claude app refuses to open a session in the archive.

The shortcut is a symbolic link, and Claude Desktop handles links carefully in SSH remote sessions, where Claude Code runs on the remote host. It leaves out some links listed in `allowedWorkspaceFolders`, such as a link inside another listed folder, and it refuses to start a session in a folder that only such a link allows. Lena should check where the link leads. Since `/srv/archive` is an ordinary working folder, she lists `/srv/archive` instead of the link. This fix doesn't apply when a link leads to an SSH user's home, a folder containing one, or a hidden folder in a home; then neither link nor target should be listed.